**No extreme requirement in either direction**

Daniel is adding AI to a property-management app. It will summarize maintenance requests, draft replies to tenants and sort incoming messages. None of this is a deep research problem, and none of it needs the fastest possible reply. He wants good answers, at a good pace, at a price that his small company can carry.

Claude Sonnet is the model family to choose when balance is the need. It offers a balanced combination of intelligence, speed and reasonable cost, and that mix works well for most practical applications.

The other two families suit sharper priorities. Claude Opus delivers the highest intelligence but brings moderate latency and higher cost. Claude Haiku is the fastest and is optimized for speed and cost efficiency rather than maximum intelligence. Since Daniel's app doesn't lean hard toward either end, he builds it on Sonnet.